Months ago, a web developer tried Claude Code on her work computer with a claude.ai account. Her agency has now connected the tool to Claude for Government, where it is in early access, and she wonders what to do about the old login.

She should remove it before her first gateway sign-in, meaning the sign-in through the **Cloud gateway** screen that leads to the agency's Claude for Government accounts. In a terminal, the command is:

```bash
claude auth logout
```

In VS Code, the **Claude Code: Logout** command does the same job.

The order matters, because signing out later also removes the gateway sign-in. If she connects to the gateway first and clears the claude.ai login afterward, she loses the new sign-in too. Once the old login is gone, she starts the gateway sign-in with `/login` at the Claude Code prompt, since she has used Claude Code on this device before.